**Q: I'm putting together a demo of extended thinking on Claude Sonnet 5.5 and need thinking blocks to show up dependably. Any recipe?**

Borrow the approach of the Claude Cookbook extended thinking notebook, which pairs a small constraint-satisfaction puzzle with `output_config={"effort": "xhigh"}`. Its puzzle asks for every valid ordering of five talks in five consecutive slots under several ordering and adjacency constraints.

The pairing helps because thinking on Claude Sonnet 5.5 (`claude-sonnet-5-5`) is adaptive: the model chooses how much to think and may skip thinking altogether, most likely on easy prompts and at lower effort. In the Anthropic Python SDK, the notebook passes these arguments:

```python
thinking={"type": "adaptive", "display": "summarized"},
output_config={"effort": "xhigh"},
```

The `"summarized"` setting matters for a demo, since the default `"omitted"` returns thinking blocks with empty text.